**Impressions, CTR and URL indexing checks in Markifact's Claude plugin: that's the `google-search-console` component, correct?**

Correct. In the Google Search Console by Markifact plugin, listed in the Claude marketplace, the `google-search-console` component works with Google Search Console through Markifact. Its description lists several uses. One is search performance reports, which cover queries, pages, clicks, impressions, CTR (click-through rate) and position. The others are AI search results, URL indexing checks and sitemap management. Both things you named therefore belong to this component: impressions and CTR are part of the performance reports, and URL indexing checks are a listed use of their own.